**Comparing what a vendor said then with what it claims now**

To test an opposing party's current story, a lawyer needs the precise language that party used at the time. Digging those lines out of large documents by hand can be skipped. After finishing a discovery analysis, Claude can be asked in the same conversation to pull the vendor's own words about each delay, grouped by milestone. Confirm every quotation against the original before putting it in a brief or sending it to a client.